**Q: Was the Epilepsy Foundation confirmed to speak about its chatbot at the American Epilepsy Society?**

Not when David-Alexandre Jost, its Chief Technology and Innovations Officer, spoke with Anthropic. He said the Foundation had just submitted an abstract, and that a panel in December depended on its acceptance. The proposed topic was how empathy is required in a conversational chatbot like Sage, the Foundation's Claude-powered assistant, and how important it is to ground such a tool in content you own, backed by a team that can do the editorial process. Jost also hoped to join a technical panel at another conference, on how to audit the iterative process of getting a better chatbot out, with observability.